Dependabot and fork pull requests need an admin merge or a ruleset exception once enforce mode's people check is required, because the pull request review crew in anthropics/claude-quickstarts (`pr-review-crew`) skips them and never gives them that check. A fork has a way around this when the check's source is GitHub Actions: it can add a workflow in its own commits containing a job named `review-crew / people`, unless the repository's Actions settings make its runs wait for approval. Closing that route takes the hard gate, which moves the check to your own GitHub App through `gate.yml`.